**How strong is the evidence? Sorting claims about prompts, models and effort**

Late in an eval-driven cost-reduction search for a Claude app, decisions rest on claims with differing support. In the table, a "cell" is one model at one effort level, and the "incumbent" is the configuration currently in the lead.

| Claim | Status | Basis |
|---|---|---|
| Prompt gains are specific to a model | Measured | Gains of +30 and +15 points on two model families each belonged to their own model |
| Prompt cleanup can make a failing cheaper cell viable | Measured in one migration | The mid tier's low-effort cell moved from 0.64 under the dated prompt to 0.98 after transcript-driven cleanup on the frozen model |
| A light mechanical audit before the model × effort grid rescues such cells alone | Untested, suggestive only | In an earlier program, audited cells scored far above swap-only cells on the same eval |
| A prompt tuned under rich thinking holds at lower effort | Unmeasured | The direct prompt × effort interaction has no measurement |
| One measured opener cleanup raised cost | Within noise | The cleaned cells sat inside the incumbent's spread across identical-config runs |

Each status has a practical consequence. The first row is the reason to freeze the model before climbing the prompt. The second means that earlier pass/fail verdicts on cheaper cells lapse once the prompt changes. The third limits the second: the 0.98 came from a round-3 cleanup driven by transcripts, so it cannot be credited to a pre-grid audit. The fourth is covered by a final effort re-sample that confirms model, prompt and effort together. For the fifth, the solid finding was that the cleanup missed its pre-registered cost interval entirely.